# Pre-launch questions for a Claude computer use project

Computer use lets Claude, called through the Messages API, operate desktop software by reading screenshots and requesting clicks and keystrokes. These are questions a reviewer might raise before such a project ships.

**Can the desktop be an employee's everyday workstation?**
Give it a dedicated container or virtual machine with only what the task needs. Claude acts on whatever appears on screen, and words in an image or on a web page can override your instructions or cause mistakes. A minimal environment caps the damage from a single wrong action.

**Can sessions share one container?**
Each session should get a dedicated container of its own.

**What must stay out of the container?**
Keep out credentials and any directory mounted from the host. Your API key and the program that calls the Messages API also remain outside. On the network side, allow only the hosts that the task uses.

**Does the SDK control the desktop for us?**
That part is yours to write. In the computer toolset, a beta class in the TypeScript SDK and the Python SDK (1.12.0 or later), each action method can be one line delegating to a backend. The backend is your wrapper around something like xdotool or a VNC client. As of October 2026, the toolset is on the Claude API and Claude Models on Google Cloud (Google managed).

**Can we deploy the minimal VNC example unchanged?**
The example, offered in Python and TypeScript, is a good place to begin, but it isn't intended for production.

**Our task never leaves the web. Is a desktop still necessary?**
No. The browser use tool is the closer match, since it reads and acts on the page directly without a full desktop.